**Checklist: oversight features for an unattended agent in the Python Claude Agent SDK**

An agent that runs overnight needs ways to label its tools, report events and stop spending. These checks use features from versions 0.1.6 through 0.1.31 of the Python Claude Agent SDK. Hooks, mentioned below, are callbacks that run on named session events.

- **Custom tools carry annotations.** The `@tool` decorator gained its `annotations` parameter in version 0.1.31, supporting MCP (Model Context Protocol) tool annotations. These are metadata hints such as `readOnlyHint`, `destructiveHint`, `idempotentHint` and `openWorldHint`. `ToolAnnotations` was re-exported from `claude_agent_sdk` in the same release.
- **Failed tool calls are handled.** Use the `PostToolUseFailure` event from version 0.1.26. A callback receives `PostToolUseFailureHookInput`, and the matching output type is `PostToolUseFailureHookSpecificOutput`.
- **Permission requests are handled.** Version 0.1.29 added `PermissionRequest`, typed by `PermissionRequestHookInput` and `PermissionRequestHookSpecificOutput`.
- **Subagent launches are recorded.** `SubagentStart`, also from 0.1.29, covers subagent startup through `SubagentStartHookInput` and `SubagentStartHookSpecificOutput`.
- **Notifications reach the log.** The third event in 0.1.29 was `Notification`, with `NotificationHookInput` and `NotificationHookSpecificOutput`.
- **Spending has a ceiling.** Version 0.1.6 added `max_budget_usd`, a maximum spending limit in USD for the session. When the budget is exceeded, the session terminates automatically.

```python
options = ClaudeAgentOptions(max_budget_usd=20)
```

Passing every check requires version 0.1.31 or later, because tool annotations were the last of these features to arrive.